**Fetching contents and getting parameter suggestions from an MCP server**

When an AI application knows a URI such as `calendar://events/2027-06` and wants the data behind it along with metadata, the Model Context Protocol (MCP) method to call is `resources/read`. When a user has typed only part of a parameter, for example "Par" for `city` in the resource template `weather://forecast/{city}/{date}`, the client can ask for an array of suggested values. That request, supported by servers declaring the `completions` capability, uses `completion/complete`.